A city council meeting was moved up at short notice, and the civic-news app's editor needs the agenda briefing this afternoon. The agent that writes it normally fires on Sunday nights, and it happens to be on hold for the summer recess.

Neither the timetable nor the hold needs changing. The job is a scheduled deployment in Claude Managed Agents (beta), meaning an agent on a recurring cron schedule, and RunDeployment triggers a manual run immediately:

```
POST /v1/deployments/{deployment_id}/run
anthropic-beta: managed-agents-2026-04-01
```

The call works while the deployment is paused, because pausing suppresses only the scheduled triggers. The run carries `trigger_context.type: "manual"`. Like a scheduled firing, the attempt writes a `deployment_run` record with either the created `session_id` or an `error.type`. From Python or TypeScript, the SDK method is `client.beta.deployments.run`.